**Q: My team runs Claude Code through Amazon Bedrock. I heard the guided setup for auto mode got support there at some point. Is that right?**

Yes. An entry in Anthropic's Claude changelog announced that Claude Code's `/auto-mode-setup` command had become supported in sessions on Amazon Bedrock. The same entry named two more platforms, Google Cloud and Microsoft Foundry, and carried the title "/auto-mode-setup is now supported on Amazon Bedrock, Google Cloud, and Microsoft Foundry."

The command is a guided setup that teaches auto mode about your environment. After reading your project and your recent sessions in it, it drafts `autoMode.environment` entries, which tell the auto mode classifier which repos, buckets, and domains you trust. To start it in a Bedrock session, run:

```
/auto-mode-setup
```